A mobile developer watched Claude Code start a command in auto mode, had second thoughts, and pressed Shift+Tab in the CLI to change the permission mode while the action was still under review. A permission prompt then appeared for that same command, and she wondered why the classifier's answer hadn't decided it.

In auto mode, a classifier model checks Claude's actions in place of the user. If the permission mode changes while one of those checks is pending, Claude Code throws away a verdict that the new mode would not have asked for. The decision then falls to her through a permission prompt. The exception is `dontAsk` mode, which denies anything that would prompt: if the session is now in `dontAsk`, the action is auto-denied instead of being offered for approval.